A lawyer who advises startups is recording a client's contract extension and wants to know which label the summary file offers for it. She uses Anthropic's claude-for-legal product-legal plugin, whose matter-workspace skill keeps a `matter.md` file for each engagement. The Matter type section of that file's template reads:

```markdown
## Matter type

[vendor MSA | customer agreement | NDA | SaaS subscription | amendment | renewal | other — with one-line rationale]
```

There are seven options: vendor MSA, customer agreement, NDA, SaaS subscription, amendment, renewal, or other. Her engagement fits renewal, and the template asks for one line explaining the choice. The skill's intake interview names a different set of typical categories for product-legal: launch, feature review, marketing claim review, risk deep dive, product area (standing), or other.